Twelve skills cover content decay, search demand, click-through rate (CTR) experiments, competing URLs, localization, brand strategy, migrations, structured data and decision logs in a single Claude marketplace plugin. The plugin's own description calls them advanced skills for Search Console SEO operations, meaning search engine optimization work. Automations.app made the plugin, which goes by the name Search Console Skills.